The "Common Issues" guide for Zoom Video SDK on Windows, included in the partner-built Zoom plugin in anthropics/knowledge-work-plugins, closes with four quick fixes:

1. Callbacks that don't fire call for adding a message loop.
2. Error 2 is fixed by subscribing in `onUserVideoStatusChanged`.
3. Error 8 is fixed by adding `Sleep(200)` between calls.
4. An abstract class error is fixed by implementing all 80+ delegate methods.